Claude was one of several AI tools that Canva offered its employees in a multi-vendor environment, and demand for Claude licenses there quickly outpaced supply, according to Anthropic's customer story about Canva. Samantha Garrett, who heads Canva's internal AI Solutions team, said, "Claude has been an extremely popular choice over the last six months." She also recalled, "We had people begging for Claude accounts—literally."